**Q: An exec sends one rambling message: model the quarter, fix the spreadsheet, draft slides, "and whatever else makes sense." Can Claude Fable 5 deal with that?**

That request touches two areas where Claude Fable 5 improves on Claude Opus 4.8. The first is enterprise workflows. On financial analysis, spreadsheets, slides and documents, Claude Fable 5 follows instructions, stays within scope and delivers professional-grade output.

The second is navigating ambiguity. Claude Fable 5 performs well when it's handed a complex, multithreaded request, one with several strands tangled together, and asked to determine the next steps. You can pass along the exec's message with the relevant material and ask Claude Fable 5 to work out what should happen next.